**Q: My whole document fits within what Claude can process. Any remaining downside to sending all of it with every question?**

Yes, fitting under the hard limit on text length removes only one of the problems. Three others remain when you put an entire large document into a prompt:

- **Effectiveness:** Claude becomes less effective with very long prompts.
- **Cost:** larger prompts cost more money.
- **Time:** larger prompts take longer to process.

Retrieval Augmented Generation (RAG) is the alternative to consider. With RAG, you split the document into smaller pieces called chunks and send only the chunks relevant to each question. The resulting prompts are smaller, so they cost less and run faster, and Claude can focus on the most relevant content. The trade-off is more upfront engineering work.